A script that reads `spend_usd`, `credit_from`, or `credit_to` from Claude for Government exports is using names that were replaced. The new names were `account_spend_usd` in the Credit burndown file, and `credit_burndown_from` and `credit_burndown_to` in `export_info.csv`. Code that expects a date range in the Credit top-ups file name is also affected, since that download moved to one date. All of this was the breaking change that release 2026.12.16.1 made to the CSV exports of an organization's Analytics page.

```text
account_spend_usd      (was spend_usd)
credit_burndown_from   (was credit_from)
credit_burndown_to     (was credit_to)
```